The "Your day" group of skills in Anthropic's Sales plugin includes these four:

- `setup` handles the first run: it shows what's connected and what each tool unlocks, learns how the user writes and renders a starter dashboard.
- `daily-briefing` gives a morning rundown of today's meetings with account context, deals closing soon, customer emails waiting and top actions.
- `call-prep` writes a pre-call brief with attendees, account history, prior call context, open opportunity status and discovery questions.
- `call-summary` turns a transcript or call notes into a follow-up email draft, a team summary and proposed CRM updates.